**A new sidebar entry in the Claude desktop app**

The sidebar of the Claude desktop app became the place to find Anthropic's design product as of June 17, 2026. On that date the claude.com changelog entry about following a user's design system said the product "also has a new home in the sidebar of the Claude desktop app." The product in question is Claude Design, then in beta on paid plans.